**The advisor tool on a cheaper driver model**

The advisor tool is the Claude API cost lever for workloads made up mostly of routine cases with a few hard ones. A cheaper model, called the driver, runs the work and makes a consult through the tool for difficult cases. The risk appears when no cheap signal exists to gate the consult, because the driver is then left to spot hard cases itself.